Restarting Claude Code's PR Steward after repeated declined model requests carries normal billing for the new session, and continued declines can end that session too. A restart is an option when PR Steward's comment on the GitHub pull request explains how to do it, and completing the work yourself is the alternative. PR Steward halts here to avoid sending more declined requests, and its comment gives the reason as `several of its requests to the model were declined`.